Two guarantees apply when Anthropic writes a transcript through the transcripts role of a customer-held S3 bucket under Claude Platform's Enterprise Frontier Safeguards (EFS). First, the transcript is encrypted under the KMS key that belongs to the CloudFormation stack, because the request has to set `s3:x-amz-server-side-encryption` to `aws:kms` (SSE-KMS) and give that key's full ARN. Second, a write aimed at an occupied object name is rejected by S3, because the request has to include `If-None-Match`. Both requirements are conditions on the `s3:PutObject` grant whose Sid is `TranscriptsWritesNamingTheKey`.